After every monitoring visit, findings have to reach both the sponsor and the site. The monitor writes up the visit and sends the document to the sponsor; the site is given the findings and answers any issues; follow-up on corrective actions completes the cycle. Anthropic's clinical-trial-protocol skill, in the `anthropics/life-sciences` GitHub repository, calls the document a monitoring visit report and includes this process in its clinical monitoring guidance.